The single person that Claude Approvals requires on a protected file, such as the policy file itself, might not be human. An agent working under its own user account, any account other than `claude`, can be counted the way a person is and can fill that requirement. Claude Approvals calls such an agent a machine user. A bot author faces narrower terms: it counts without approving only if the `seats` set includes it, it opened the pull request, and it pushed the latest commit.